**I added a folder to `sandbox.filesystem.ask`, yet Claude Code read a file in it without prompting me. Is the setting broken?**

Probably not. `sandbox.filesystem.ask` (Claude Code v2.1.354 or later) gates sandboxed commands, and several kinds of access fall outside it. These include Claude's file tools, commands that run outside the sandbox, and reads permitted by an applied `sandbox.filesystem.allowRead` entry located at the listed path or inside it.

Linux and WSL2 add another exception. The folder the session started in, or a working directory you added, stays readable when it is the listed path or lies within it. Work out how Claude reached the file, and you will likely find one of these cases.